Someone who wants Zacks Investment Research's financial data available directly in an AI chat can find it in the Claude marketplace, where it is offered as a plugin. That plugin is called Zacks Data, and its page is claude.com/marketplace/plugins/zacks-data. "Trusted Financial Data from Zacks Investment Research" is the short description that the listing gives for it.